Last week an analyst reported a problem in the Epiq Access platform, and this morning he can't remember whether it was resolved or whether anything else he raised is still pending. He could look through the platform, but the Epiq Access plugin for Claude offers a shorter route. Checking support issues and their status is one of the uses named on its Claude marketplace listing, with the example question "Do I have any open tickets?" A ticket here is a support issue logged with the platform. He asks in those everyday words, because the plugin is described as taking natural language questions without the user navigating the platform. Two of the tools that the listing names refer to support tickets: `get_my_support_tickets` and `get_support_ticket_details`.